**Q: Do I have to list every internal subnet myself to keep self-hosted Claude Managed Agents sandbox pods off my cluster network? We run `egress.mode: publicInternet` on GKE.**

Not all of them. The `cma-sandboxes` Helm chart, which runs the dispatcher and sandbox pods, already blocks four private ranges: `10.0.0.0/8`, `172.16.0.0/12`, `192.168.0.0/16` and `100.64.0.0/10`.

Two kinds of address go under `egress.clusterCIDRs` in `cma-values.yaml`. One is the cluster's API endpoint, which usually has a public address that sandboxes with internet access could otherwise reach. The other is any pod, service or node range that falls outside those four blocks.

On GKE, print the endpoint with your cluster's name:

```bash
gcloud container clusters describe my-cluster --format 'value(endpoint)'
```

Then list it:

```yaml
egress:
  mode: publicInternet
  clusterCIDRs:
    - 203.0.113.10/32   # the cluster's API endpoint
```